**Q: Where do updates logged with the litigation-legal plugin end up, and what does an entry look like?**

The `/matter-update` skill in Anthropic's litigation-legal plugin writes to `~/.claude/plugins/config/claude-for-legal/litigation-legal/matters/[slug]/history.md`, where `[slug]` identifies the matter. The most recent entry sits at the top, directly under the `---` that follows the header. Entries use this template:

```markdown
## [YYYY-MM-DD] — [Event type]: [short title]

[Paragraph summary.]

**Fields changed:**
- [field]: [old → new]
- [field]: [old → new]

**Related doc:** [path, if provided]
```

A dated heading with the event type and a short title comes first, followed by a paragraph summary. Changed fields are listed in old → new form, and that block is omitted when no fields changed. The "Related doc" line holds a path if one was provided.